**Q: I've run security programs for years, and my first question for any vendor is containment. How does Chainguard isolate its Mythos runs, and where does our source code go?**

Chainguard calls its approach "Isolation by design." Every run of the harness that Mythos uses to hunt vulnerabilities happens in its own microVM sandbox, and that sandbox is built from source on Chainguard OS. Chainguard's Claude Marketplace listing gives three properties for it: no network egress, no credentials inside, and full audit logging. On your second point, Chainguard states that customer source code never leaves Chainguard's isolated environment. These are Chainguard's own statements about its design, and the per-run sandbox applies to every run.